Pulling the text out of a Claude reply in Ruby is a matter of selecting content blocks by class: `message.content.grep(Anthropic::Models::TextBlock).first` returns the first text block. On Amazon Bedrock's `bedrock-mantle` endpoint, the message comes from a call with the keywords `model:`, `max_tokens:` and `messages:`, made on a region-specific client. The class of that client is `Anthropic::BedrockMantleClient`.

```ruby
require "anthropic"

client = Anthropic::BedrockMantleClient.new(aws_region: "us-east-1")

message = client.messages.create(
  model: "anthropic.claude-fable-5-1",
  max_tokens: 1024,
  messages: [{role: "user", content: "Describe the tide in one line."}]
)

text_block = message.content.grep(Anthropic::Models::TextBlock).first
puts text_block.text if text_block
```